**Why is `recommended_model` missing from my refusal?**

*Hi all, I expected every blocked Claude Fable 5 response to tell me which model to try next through `stop_details.recommended_model`, but mine never include it. I haven't set up any fallback yet. Am I missing something?*

The absence is expected. The Claude API fills in `stop_details.recommended_model` in one case only: you configured `fallbacks` for server-side fallback (beta header `server-side-fallback-2026-06-01`), and the fallback couldn't execute because the fallback model's rate limit was exhausted or it was overloaded. The field then names the model to retry directly, such as `"claude-opus-4-8"`.

On a plain classifier block, where Fable 5's safety checks stop a request and no fallbacks are configured, the field isn't present at all. Your code should not count on finding it.